In a product manager's draft slide, the user counts for three feature groups add up to more than the total number of users. Before presenting, Hannah needs to know whether that is a bug or something she should explain.

The calculation checks in `/validate-data`, a skill in the data plugin of Anthropic's knowledge-work-plugins repository, address this. The subtotals check says parts should add up to the whole where that is expected, and if they don't, the analysis should explain why, for example because of overlap. The join correctness check confirms that JOIN types are appropriate (INNER vs LEFT) and that many-to-many joins haven't inflated counts. The metric definitions check confirms that metrics match how stakeholders define them, with any deviations noted.

If Hannah's groups overlap, she states that on the slide. If a join multiplied rows, the query needs fixing first.